`/usr/bin/env` with `-u <key>` is how Anthropic's Python example session for the Claude API bash tool launches `/bin/bash` without certain environment variables. It passes one `-u` pair for each of three names, so the commands that Claude requests don't inherit the API key and tokens:

```python
keys = ["ANTHROPIC_API_KEY", "ANTHROPIC_AUTH_TOKEN", "ANTHROPIC_IDENTITY_TOKEN"]
unset = [arg for key in keys for arg in ("-u", key)]
self.process = subprocess.Popen(
    ["/usr/bin/env", *unset, "/bin/bash"],
    stdin=subprocess.PIPE,
    stdout=subprocess.PIPE,
    stderr=subprocess.STDOUT,
    start_new_session=True,
    text=True,
)
```